**Which GitHub token mounts a public repo**

Public-repo read access on a fine-grained personal access token is all it takes to mount a public repository like `anthropics/claude-cookbooks` in Claude Managed Agents (beta `managed-agents-2026-04-01`). The session runs on an Anthropic-hosted `anthropic_cloud` environment, as self-hosted sandboxes don't clone GitHub repositories. In Python, the token can be kept in the `GITHUB_TOKEN` environment variable and passed along:

```python
"authorization_token": os.environ.get("GITHUB_TOKEN")
```

The field that receives it is `authorization_token`, on the session's `github_repository` resource.